**Which imports do I add before writing `read_resource` in my Python MCP client?**

Add these two:

```python
import json
from pydantic import AnyUrl
```

Each has one job in a Python MCP (Model Context Protocol) client's `read_resource` function, which fetches data that an MCP server exposes as a resource. `AnyUrl`, from pydantic, wraps the resource URI string before it goes to the session, as in `self.session().read_resource(AnyUrl(uri))`. The `json` module parses resources whose MIME type is `application/json`, through `json.loads(resource.text)`. Plain text resources are returned as they are, so `json` only comes into play for the JSON case.